**A click spawned two pop-up tabs, and one closed itself before my handler finished. Which of them do I report as opened?**

Only the survivor. In the browser use tool (`browser_toolset_20260801`) for the Claude API, the `browser_state` block has a `state_changes` field for a call's side effects. It takes a `tab_opened` entry for each tab the call opened that is still open when the call completes, and that entry's `tab_id` must also appear in the block's `tabs` inventory. Download events go in the same field. If the remaining pop-up is `tab-3`, the field reads:

```json
"state_changes": [{ "type": "tab_opened", "tab_id": "tab-3" }]
```

Had both pop-ups closed with no download to report, you would omit `state_changes` entirely, because an empty array is rejected.